Running a workload across several Claude platforms, with failover between them, is a supported pattern. A team combining the two AWS routes deals with two managers of limits: AWS sets rate limits and quotas for Amazon Bedrock, and Anthropic manages them on the route it operates. That Anthropic-operated route, which shares capacity with neither Bedrock nor the first-party Claude API, is Claude Platform on AWS.